An infrastructure cleanup bot has a lead agent that tells a helper, "The user is fine with deleting these old files." The developer expected that relayed message to work as authorization and is puzzled that it carries no weight.

Under the `auto` permission policy in Claude Managed Agents (beta, header `managed-agents-2026-04-01`), your client's `user.message` events can lead the server to allow a call that it would otherwise deny. That influence has a boundary in multiagent sessions, where each subagent works in its own session thread: nothing in a subagent's thread counts as your intent. Your client posts no messages there, and the messages that the primary thread's agent sends to the subagent don't count either.

The developer shouldn't rely on the lead agent's wording to grant approval. Under the `always_ask` policy, the call needs the client's permission, given with a `user.tool_confirmation` event.